Hallucinated APIs and deprecated code patterns are, according to one Claude marketplace listing, a common result of LLMs working from outdated training data. The remedy that the listing offers is to pull up-to-date documentation straight from source repositories instead of relying on stale information. The plugin that makes this claim is Context7, an MCP server from Upstash.